**The compaction-triggering request is a costly place for changes**

The request that triggers compaction runs a summarization pass over the context, and cache-breaking changes on that request make the pass more expensive. In Anthropic's August 2026 triage-agent test on Claude Sonnet 5 with the 5-minute prompt cache, a switch from low to default effort plus one added tool forced the pass to write the 81,000-token context instead of reading it. The pass cost $0.21 USD against $0.04 USD, and sessions cost $0.92 USD against $0.75 USD for changes on the request after compaction.